**I'm on the legal side and fairly new to Anthropic's programs. Is Enterprise Frontier Safeguards generally available, and which terms is it offered under?**

Enterprise Frontier Safeguards (EFS) is in beta. Anthropic makes it available under the agreement that your company has with Anthropic. Examples of the terms involved are:

- the Internal use only terms
- the Commercial Terms of Service, at https://www.anthropic.com/legal/commercial-terms
- the Service Specific Terms, at https://www.anthropic.com/legal/service-specific-terms

The beta status and these terms are relevant when your company uses Claude inside a software vendor's product and applies for EFS from that vendor's link to the Verification Portal, Anthropic's site for program applications.